When a per-variant column comes out blank in a lite eval report, either no rep (repeat run) finished with an ok `status`, or the runner did not write `grade` in the `{metric_id: number}` dict form. Looking for such blanks is one of the checks before handover in `/claude-api build-eval`; the other is confirming the header's counts of variants and cases. These checks cover reports generated by `build-report-lite.mjs`.